Daniel's document-review panel inside Claude has a hard-coded white background and black text. A colleague who uses dark mode complains that it glares in the middle of the conversation.

The panel is an MCP App, an interactive interface in Claude's conversational flow, so it automatically receives the host's style variables as CSS custom properties. Claude's design guidelines for MCP Apps style the app container with four of these tokens:

```css
.my-app {
  background: var(--color-background-primary);
  color: var(--color-text-primary);
  font-size: var(--font-text-md-size);
  line-height: var(--font-text-md-line-height);
}
```

The color tokens adapt automatically to light and dark mode. `color-background-primary` is `#FFFFFF` in light mode and `#30302E` in dark mode, and `color-text-primary` is `#141413` and `#FAF9F5` respectively. The typography tokens set `16px` text with a `1.4` line height. Daniel swaps his fixed values for this rule.